**Where are the agents tuned for travel in anthropics/commerce-agents, and what do those settings change?**

Both agent configs for the ACME Travel example are in `api/agent_config.py`. The shopping config, which drives the storefront, asks for `travel_date` on dated searches and sets a `domain_rules` line about naming places. The merchant config, which drives the supplier's portal, adds the field `nightly_rate` to two lists: `price_bearing_fields` and `listing_update_blocked_fields`. The `travel_date` value connects to the storefront backend `MockTravel`, which enforces that filter as availability and returns dated results as quotes.